**`status.healthy` in three cases where webhooks fall short**

`status.healthy`, read from the Claude Admin API for a customer-owned storage bucket, can show what Claude API organization webhooks (beta) miss:

- It is `false` if the bucket failed before you added the storage events to an endpoint, where `external_storage.failed` might be missed.
- It is usually `false` if buckets at several organizations, yours included, start failing on the same day, where both events and the emails might be missed.
- It stays up to date if your default workspace's encryption key fails and encrypts the endpoint's name, description or signing secret, where every event might be missed until the key works again.